**`$client->beta->files->list()` and `Anthropic\PageCursor`**

`$client->beta->files->list()` in the Anthropic PHP SDK returns an `Anthropic\PageCursor`, which has `data` and `nextPage`, and it paginates with `page` and `ids`. This has held since version 0.45.0 (2026-08-31). Earlier versions returned an `Anthropic\Page` with `data`, `hasMore`, `firstID` and `lastID`, and paginated with `beforeID` and `afterID`. `pagingEachItem()` was left unchanged.

```php
$page = $client->beta->files->list();
$files = $page->data;
$next = $page->nextPage;
```